**True or false: four beliefs about Claude and the Ruby SDK**

**"Ruby developers can build on the Agent SDK."**
False for now. The Agent SDK is not yet available for Ruby. The Anthropic Ruby SDK does support the Claude API, and it includes a tool runner in beta, reached through `client.beta.messages.tool_runner()`.

**"Every item in `message.content` has a `.text` method."**
False. The array mixes block classes such as TextBlock, ThinkingBlock and ToolUseBlock, and `.text` raises NoMethodError on anything other than a TextBlock. Filter by type first, and compare against the Symbol `:text` rather than the String `"text"`:

```ruby
message.content.each do |block|
  puts block.text if block.type == :text
end
```

**"Default effort is the same across recent Opus models."**
False. The `output_config.effort` setting governs how deeply Claude Opus 5.6, Claude Sonnet 5.6 and Claude Opus 5.5 think, and on those three it starts at `medium`. Claude Opus 5 starts at `high`. A request that leaves effort unset therefore changes level when it moves from Claude Opus 5 to Claude Opus 5.5.

**"A 401 can persist even after the `ant` sign-in has been renewed."**
True. Through at least gem 2.22.0, the Ruby client never renews an `ant auth login` sign-in, and running `ant models list` is what refreshes it. When the 401 continues after that, the `ant` command-line tool and the gem may be reading different folders. Check `XDG_CONFIG_HOME` to find out whether they do.